An admin who reaches the fourth step of Claude Tag setup, sees a list of public Slack channels, and finds the launch button unavailable needs to pick a channel. One selection is enough. The requirement applies only if the step lists public channels. Claude Tag, offered on Team and Enterprise plans, brings Claude into Slack, and the button held back by this rule is `Launch Claude Tag`.